# Letting Claude drive the browser automation you already have

A freight broker books shipments through carrier portals that have no API. The team already has a Playwright wrapper, and someone currently translates Claude's text suggestions into clicks by hand-written glue code.

The Claude browser use tool fits, through the beta browser toolset class in the Python and TypeScript SDKs. You write a driver, which is the code that operates the browser, by subclassing `BetaAbstractBrowserToolset20260801`. Python imports it from `anthropic.tools.browser`, and TypeScript imports it from `@anthropic-ai/sdk/helpers/beta/toolsets`. Each browser action, such as `navigate`, `screenshot` or `left_click`, becomes a member method that hands the work to your backend.

```python
from anthropic.tools.browser import BetaAbstractBrowserToolset20260801


class PortalBrowser(BetaAbstractBrowserToolset20260801):
    def __init__(self, backend, **options):
        super().__init__(**options)
        self.backend = backend

    def left_click(self, context, input) -> None:
        self.backend.click(input.target, input.tab_id)
```

This excerpt shows one action. A complete driver also supplies the required state report, named `_browser_state` in Python.